To learn when a screen share begins or ends in a Zoom meeting, subscribe to `meeting.sharing_started` and `meeting.sharing_ended`. Arrivals and departures come through `meeting.participant_joined` and `meeting.participant_left`. Scheduling, a settings change and deletion trigger `meeting.created`, `meeting.updated` and `meeting.deleted`, and the start and finish of the meeting trigger `meeting.started` and `meeting.ended`. The partner-built Zoom plugin in Anthropic's knowledge-work-plugins repository groups these under Meeting Events in its webhook subscriptions reference.